The Serena MCP server, a semantic code analysis plugin in the Claude plugin marketplace, supports over 30 programming languages. Its listing names seven of them: Python, JavaScript, TypeScript, Java, Rust, Go and C++. To deliver what the listing calls "precise code understanding," Serena makes use of Language Server Protocol integration, and its retrieval and editing tools act on code at the symbol level.